Caching an identity provider's JWT and handing it over again on the next attempt looks harmless, but it breaks authentication to the Claude API when the JWT has a `jti` claim. Workload Identity Federation treats such tokens as single-use unless configured otherwise, and retry loops are where the repeat most often creeps in. If your code fetches JWTs from the provider itself, request a new one every time you exchange it for an Anthropic access token. The repeated exchange is refused with the reason `jti_reused`.